SEP-2567 (created 2026-03-11), the proposal that removes sessions from the Model Context Protocol (MCP), makes clients simpler. Under it, a client no longer tracks or resends session identifiers, and it no longer has to determine whether a given server is stateful. Caching the results of list endpoints such as `tools/list` also becomes safe.